**Decision guide: which Claude Code version introduced the feature you need**

This guide matches a need to the release of Claude Code, Anthropic's agentic coding tool, that first delivered it.

**If an agent should keep persistent memory,** look to 2.1.33. That release added the `memory` frontmatter field for agents, with a choice of `user`, `project` or `local` scope.

**If you want to use Claude Sonnet 4.6,** support for it arrived in 2.1.45.

**If your SDK application must track rate limits,** 2.1.45 is also the release to check for. It added the `SDKRateLimitInfo` and `SDKRateLimitEvent` types, through which consumers receive status updates covering utilization, reset times and overage information.

**If plugin settings live in an extra directory,** 2.1.45 added support for reading `enabledPlugins` and `extraKnownMarketplaces` from `--add-dir` directories.

**If you want your own spinner tips,** the `spinnerTipsOverride` setting dates from 2.1.45. Its `tips` key holds an array of custom strings, and adding the optional `excludeDefault: true` hides the built-in tips so that only yours appear.

**If you rely on claude.ai MCP connectors,** using them in Claude Code became supported in 2.1.46.

**If startup and file suggestions feel slow,** 2.1.47 addressed both. Deferring SessionStart hook execution reduced time-to-interactive by about 500ms. Suggestions for `@` file mentions appear faster because the index is pre-warmed on startup and session-based caching is refreshed in the background.